The bucket alerts and key alerts of a poetry-workshop platform all go to one URL. On the day the key for the organization's default workspace was disabled, that URL heard nothing, not even about that key.

Organization webhooks (beta, Claude API) have this exception. If the default workspace's encryption key fails, and that key encrypts the endpoint's name, description, or signing secret, the endpoint might miss every event until the key works again. The gap includes the key's own `external_key.failed`, the event that reports a key management service refusing a customer-managed encryption key.

Silence from the endpoint is therefore no proof of health. The developer needs a signal that doesn't pass through it: alerts on the Messages API errors `cmek_key_disabled`, `cmek_key_network_blocked` and `cmek_key_unreachable`. The team should also catch up on missed events at a regular interval.